**Code review: reading a `CreateMessageResult` after SEP-1577**

The TypeScript function under review belongs to a Model Context Protocol server that calls `sampling/createMessage` (sampling asks the client for a model response) and looks for tool calls. The review applies the types of SEP-1577, created 2025-09-30, a Final proposal preserved as history; the current specification has the last word.

```typescript
function toolCalls(result: CreateMessageResult) {
  if (result.stopReason !== "tool_use") return [];
  return result.content.type === "tool_use" ? [result.content] : [];
}
```

**Wrong spelling of the stop reason.** `"tool_use"` is a value of the Anthropic API's `stop_reason`, listed in the proposal as `"end_turn"`, `"max_tokens"`, `"stop_sequence"`, `"tool_use"`, `"pause_turn"` and `"refusal"`. The sampling field `stopReason` names `"endTurn"`, `"stopSequence"`, `"toolUse"` and `"maxToken"` in camelCase. It also remains an open `string`, as it was before the proposal, so the type does not reject the mistake.

**A single block is assumed.** `content` used to be one text, image or audio block, and SEP-1577 widened it to `AssistantMessageContent | AssistantMessageContent[]` with `role` always `"assistant"`. Arrays MUST NOT be returned before spec version Nov 2025, which preserves compatibility on the wire. Existing code can break with new SDK releases all the same, since it has to test which form it received.

```typescript
function toolCalls(result: CreateMessageResult) {
  if (result.stopReason !== "toolUse") return [];
  const blocks = Array.isArray(result.content)
    ? result.content
    : [result.content];
  return blocks.filter((b) => b.type === "tool_use");
}
```

The remaining `"tool_use"` comparison is correct. It matches the `type` of `ToolUseContent`, the assistant block defined as `{ type: "tool_use"; name: string; id: string; input: object }`.